**New to Claude message threads here. If a request blows up halfway through a turn, do I need rollback logic for my local transcript?**

You don't, provided you write to the transcript last. With message threads (beta `message-threads-2026-08-12` on the Messages API), your copy of the conversation should change only after a successful reply that isn't a refusal. In Python, those final steps are:

```python
history.extend(new_messages)
history.append({"role": "assistant", "content": reply.content})
previous_id = reply.id
```

The first line records what you sent, the second records Claude's reply, and the third saves the `id` to pass as `previous_message_id` on the next continue request. An error raised earlier skips all three lines, so a failed turn leaves `history` untouched. When `reply.stop_reason == "refusal"`, set `previous_id = None` and return before these lines.